`ResponseValidation = true` turns on upfront type checking in the Anthropic C# SDK. Responses from the Claude API are then checked for being completely well-typed, and the application doesn't have to call `Validate` on each one. Without the option, a mismatch surfaces as `AnthropicInvalidDataException` only when the affected property is directly accessed. Setting it in the object initializer enables it for the whole client:

```csharp
using Anthropic;

AnthropicClient client = new() { ResponseValidation = true };
```